`#if defined(WIN32)` is the preprocessor guard that the Zoom plugin's singleton hierarchy guide recommends for cross-platform apps built on the Zoom Meeting SDK. The guide, part of a partner-built plugin in Anthropic's knowledge-work-plugins repository, says to put the guard around access to Windows-only controllers, of which it counts 20. Live streaming is one such Windows-only feature. Here `meetingService` points to the `IMeetingService`:

```cpp
#if defined(WIN32)
IMeetingLiveStreamController* liveCtrl = meetingService->GetMeetingLiveStreamController();
#endif
```